Fast mode and advisors split an otherwise similar group of upgrades to Claude Opus 5.6. Leaving Claude Opus 5, you review fast mode requests; leaving Claude Opus 4.8, 4.7, or Claude Sonnet 5 with the advisor tool, you select a supported advisor and plan for advice that is encrypted. All four models then share the rest of this Messages API work: a 128,000 output token cap per batch request, an explicit effort level, computer use on the toolset with a revised agent loop, `auto` instead of forced tool calls, and no `disabled` thinking type.